**Q: Type for what I can send into a Managed Agents session?**

That is `BetaManagedAgentsEventParams`. In the beta Claude Managed Agents API, it is the union type for event parameters that can be sent to a session, which means a value of this type is one of several member types. The union has seven members. Three of them are `BetaManagedAgentsUserMessageEventParams`, `BetaManagedAgentsUserInterruptEventParams` and `BetaManagedAgentsUserToolConfirmationEventParams`, and there are four more besides those. Events are sent to a session through the Send Events endpoint:

```
POST /v1/sessions/{session_id}/events
```